Approving the same trusted website again and again can be avoided by granting access for that site. Once you do, Claude works on that specific domain without repeated approval requests. For a site it hasn't visited before, whether Claude asks first comes down to the permission mode you are using. The per-domain grants are called site-level permissions, and both controls belong to the Claude in Chrome browser extension.